**Tool search versus mid-conversation tool changes**

Tool search and mid-conversation tool changes are two Claude API features that affect which tools Claude has available, and they differ in who decides. Tool search serves discovery: Claude finds what it needs in a large tool library on its own. Mid-conversation tool changes, a beta feature built on `tool_addition` and `tool_removal` blocks, serve control: the application determines that the tool set is different now and states so explicitly. Typical triggers are a mode switch, a resource that became available, and a capability that should be revoked.